**Q: I manage several Asana portfolios, and I heard the Asana connector for Claude has tools for those and something for status too. Did I hear correctly?**

You did. The Asana connector in the Claude marketplace, which links Claude to Asana, lists three tools with "portfolio" in their names and one status tool:

```
get_portfolio
get_portfolios
get_items_for_portfolio
get_status_overview
```

The first two differ only by the final letter: `get_portfolio` is singular and `get_portfolios` is plural, and they are listed as separate tools. The third, `get_items_for_portfolio`, refers by name to the items in a portfolio. The status tool is `get_status_overview`. All four names begin with `get`.